**Cowork shows up under both "local" and "remote" transcripts in the Compliance API. Why does the difference matter?**

It decides how long the transcript is stored. A local session transcript comes from a session on a user's machine, in apps such as Cowork and Claude Code. Those are stored for 6 years by default. If your organization sets a finite custom conversation retention period in claude.ai, that period replaces the 6 years.

A remote session transcript comes from Cowork in the cloud or Claude Tag, and it has no default retention period.

Data handling arrangements change the local rule: local sessions with zero data retention (ZDR) in effect aren't captured, and HIPAA readiness limits storage of Cowork and Claude Code local transcripts to 30 days.